Four million characters is the ceiling in Claude Code for a skill, command or hook once its arguments are filled in. Because the arguments count toward that total, a short skill given a very large argument can cross the line as well as a long one. Going over produces the error `This skill, command or hook and the arguments filled into it add up to more than 4,000,000 characters`.